**Forum thread: "Do the 4.x Claude models work with structured outputs?"**

*Question.* My application calls several Claude models from the 4.x generation through the Claude API. I would like replies in a JSON shape that I can predict. Do I have to move everything to a version 5 model first?

*Accepted answer.* That depends on the exact IDs, but several 4.x models are covered. The feature you want is structured outputs: your request carries a JSON schema, and Claude's response follows it. Its status is stable.

Here is the support list for the Haiku, Sonnet and Opus lines, split by generation:

| Line | 4.x IDs | 5.x IDs |
|---|---|---|
| Haiku | `claude-haiku-4-5-20251001` | `claude-haiku-5-5` |
| Sonnet | `claude-sonnet-4-6` | `claude-sonnet-5`, `claude-sonnet-5-5`, `claude-sonnet-5-6` |
| Opus | `claude-opus-4-5-20251101`, `claude-opus-4-6`, `claude-opus-4-7`, `claude-opus-4-8` | `claude-opus-5`, `claude-opus-5-5`, `claude-opus-5-6` |

That makes two Haiku models, four Sonnet models and seven Opus models. On the 4.x side, Opus has four entries, while Haiku and Sonnet have one each.

Pay attention to the two 4-5 entries when you compare strings. They are the pair listed under dated model IDs, meaning the name ends in a date stamp: `claude-haiku-4-5-20251001` and `claude-opus-4-5-20251101`. The stamps look alike but differ, 20251001 for Haiku and 20251101 for Opus, so copy each one in full.

*Reply from the asker.* We run `claude-sonnet-4-6` and `claude-opus-4-7`. Both appear in the table, so I can add a schema to those requests and keep the models as they are.